**Admin saved a hotfix in claude.ai and members never got it**

*Our pipeline promoted a build via the Claude Enterprise Plugins API, then an admin saved a fix on top. It's stored but not live. Bug?*

This is expected. When the pin was last set through the API, a version an administrator saves in claude.ai is stored and not served until someone chooses it, whichever version was newest beforehand.

Two cautions apply if you rely on this. No field shows where the pin was last set, and a pin set through the API before November 8, 2026, should be treated as set in claude.ai. A pipeline that should determine what is served therefore sets the served version through the API on every run, even when that version is already served.